Kenji, a QA tester at a company selling webinar software, has to write a test plan for the desktop client's embedded Zoom meetings after its dependencies are updated. He is unsure which meeting actions to cover and what to check in each. The partner-built Zoom plugin in the anthropics/knowledge-work-plugins repository answers in the Version Drift guide of its Electron Meeting SDK skill. The fourth step of the guide's control strategy reads: "Run callback/error-code regression tests for join/start/audio/video/share." A regression test checks that behavior which worked before still works. The step exists because, as the guide warns, Electron SDK integrations are sensitive to dependency drift. Kenji's plan therefore has five areas, which are join, start, audio, video and share, and in each one he tests both the callbacks and the error codes.